**Q: I'd like to drop my app's instruction right after Claude's reply, just before the user's next message. Is that a legal spot for a system-role message?**

No. In the Claude API, a mid-conversation `role: "system"` message has rules on both sides. It must come after a `role: "user"` message, or after an `assistant` message that ends in server-tool use. And it must either be the last entry in `messages` or have an `assistant` turn directly after it. Your spot puts a user turn after it, so place it behind the user's message:

```json
"messages": [
  ...history,
  {"role": "user", "content": "..."},
  {"role": "system", "content": "Reply in bullet points from now on."}
]
```

This applies on supporting models and platforms, such as Claude Sonnet 5.6; Claude Sonnet 5 lacks the feature.